An empty label or a 300-character one falls outside what Claude Managed Agents allows for a new agent, whose human-readable label must run from 1 to 256 characters. The agent must also say which Claude model it uses. A plain ID such as `"claude-opus-5-6"` is enough, while an object with `id`, `speed`, `effort` and `inference_geo` is the alternative form. These two mandatory inputs to `agents.create()` are `name` and `model`; every other configuration field is optional.